**When a chat stops saving time**

Directing each step yourself, as happens in a chat, means the AI's time savings end when you leave. Handing over the entire workflow is the alternative, and it is called working agentically. A scientist who wants to practice it, and come away with an agent that sends weekly reports on the field and a tested skill that handles some work in the scientist's own manner, can take "Learn to work agentically" in the Claude Academy course AI Fluency for Scientists (beta).